On his first morning, a new accountant opens Claude Desktop on his company laptop and tries to start a chat. Nothing starts, and a banner about a configuration problem appears.

His firm runs a third-party (3P) deployment, where the app needs connection settings for the firm's provider. Claude Desktop v4.29.0 (2026-10-27) changed Chat, Cowork and Code sessions so that they no longer start while those settings are missing, invalid or not yet fetched from the organization's server. Claude says so at once.

That release also improved the "Configuration sync issue" banner for the case where a configuration was fetched but holds no connection settings Claude can use. The banner began telling users to contact their administrator, and it gained "Copy report for IT". The accountant can choose that option and send the report to his help desk.